**Can I look up a colleague's contact info through the Microsoft 365 connector in Claude Desktop 3P?**

You can, as of the update that the Claude changelog announced on Dec 10, 2026. That update to the built-in Microsoft 365 connector let users find a coworker's contact details in people search, alongside new support for SharePoint lists and HTML pages, OneNote, and sharing links. It is available in Claude Desktop on third-party (3P), the version that sends model inference through a provider your organization configures. Your admin chooses which of these additions you can use through the connector's scope setting, so access to contact details depends on that choice.